**Questions and answers on Lovable's origins and outlook**

*What does Anthropic claim about Lovable?*
Anthropic's customer case study on Lovable, a startup that turns app descriptions into software, carries the headline claim that Lovable helps anyone create software 20x faster with Claude.

*Was the product first meant for people who can't code?*
Its forerunner was not. In early 2023, CEO and co-founder Anton Osika spent a weekend on a side project intended to help developers move faster with AI. After he posted it to GitHub as an open-source experiment, it went viral among people other than the developers he had in mind. Within a few days he concluded, "It's going to be a completely new type of interface," and he mapped out the future Lovable with co-founder Fabian Hedin.

*Does Osika call it a code generation company?*
He rejects that label. "We're not in the business of code generation," he says. He describes the business as "unlocking new economies and empowering every human out there who wants to create something," and adds: "We take something that's super complex, and we try to make it seem very, very simple."

*Where does the name come from?*
It reflects Osika's belief about what software is for. "Fundamentally, I think software should be about human emotions and the way to create products that really delight," he said.

*What does he consider hard to earn?*
Osika points to trust. He called a trusted brand that people love and keep coming back to "very, very rare in AI," and said that it is "not something that you magically achieve."